**Where the model, the version and the streaming choice go in a Claude request on Google Cloud**

Three pieces of information have to travel somewhere in a request to Claude: the model name, the API version and the choice to stream the response. The two Claude offerings on Google Cloud place them differently.

Claude Models on Google Cloud (Anthropic managed) exposes Claude API endpoints of the form `/v1/{endpoint}` and keeps the Claude API request format. The body carries `model`. The `anthropic-version` header carries the version. Streaming is also a body setting, `"stream": true`. The URL uses the host `claude.googleapis.com`, includes your workspace ID and finishes with a Claude API path such as `.../invoke/v1/messages`.

Claude Models on Google Cloud (Google managed) exposes prediction endpoints of Agent Platform, the Google Cloud service through which Google operates Claude models. Here the URL does more of the work. Its path contains `.../publishers/anthropic/models/{model}`, so the model is named in the URL. The path ends in `:rawPredict`, or in `:streamRawPredict`, the separate endpoint for streaming. The version moves the other way, out of the header and into the body as `anthropic_version`. The host is `aiplatform.googleapis.com`, `aiplatform.us.rep.googleapis.com`, `aiplatform.eu.rep.googleapis.com` or `{region}-aiplatform.googleapis.com`.

| Item | Anthropic managed | Google managed |
| --- | --- | --- |
| Model | Body field `model` | URL path |
| Version | Header `anthropic-version` | Body field `anthropic_version` |
| Streaming | Body field `"stream": true` | `:streamRawPredict` endpoint |

The spelling of the version name changes along with its position. The header is written with a hyphen, and the body field is written with an underscore.